Yusuf leaves a background session in Claude Code that uses `/loop` to wake up and check a deployment. On an earlier version he came back one morning to find that the check had never fired, with no error to explain it.

A restart or shutdown could silently lose such a wakeup. Claude Code 2.1.290, released on October 5, 2026, changed the handling: background sessions waiting on a scheduled wakeup (`/loop`) began to be left running through updates and low memory.

The release also dealt with the opposite case. A background session whose scheduled task is gone began moving to Completed about 20 seconds later, and it can be updated or shut down when idle.

On 2.1.290 or later, Yusuf's session stays up while its wakeup is pending, and it shows as Completed shortly after its scheduled task no longer exists.